Several QuickBooks register rows can carry one date and one vendor with differing amounts and still not be duplicates. That pattern is how a purchase spread over several categories shows up, and the month-end-prep skill in Anthropic's small-business plugin calls it a split transaction. To avoid mistaking splits for duplicates, Claude is told to group the rows first and flag duplicates afterward. The grouping field is `TxnID`, since a shared ID marks parts of the same transaction.